After moving its fleet-maintenance agent to a rebuilt server, a regional bus operator finds that every call to the parts-ordering tool fails, although the stored credential never changed. Adding a fresh credential of the same type is rejected too.

The credential is of type `wag`, a workload authorization grant, where self-hosted Claude Managed Agents asks an OAuth authorization server for the agent's access token. The rebuilt server lacks `agent_identity.wag.authorization_servers`, the list of authorization servers to ask. When that list is missing, no new `wag` vault credential is accepted, and calls under an already stored one fail.

The setting is file-only, so no environment variable can supply it. It goes in `compose.config.yaml` on Docker Compose, or in the `server.config` Helm value on Kubernetes. Grants also depend on the agent identity settings and on entries in `mcp.allowed_hostnames`. After the edit, the servers need a restart.